**`--hold-idle-file` and `--max-hold-min`**

`--hold-idle-file` and `--max-hold-min` are two options of `self-hosted-runner` in Claude Code. They were added together in version 2.1.311, released October 26, 2026. Their purpose is to keep an idle session while the host reports processes that the session left running. Running `claude --version` shows which Claude Code version is installed.